`allowed_fallback_models`, available on `GET /v1/models/{model}`, lists the permitted fallback models for a model under server-side fallback, the Claude API beta that retries refused requests. An entry in `fallbacks` that names a model outside that list, the requested model itself, or a model you can't access gets a 400 `invalid_request_error`:

```text
'{entry}' is not a valid fallback target for '{model}'. See this model's `allowed_fallback_models` on GET /v1/models/{model}.
```

Replace the entry with one of the permitted models.